The owner of a pet supply store dislikes stiff marketing language and often wants a price added at the last minute. He asks whether he gets to read and fix the wording before anything is lined up to publish.

In Stage 3 of the canva-creator skill's worked example, part of Anthropic's small-business plugin, Claude drafts a separate caption for each social post, written in the voice set by the owner-approved brief. The sample boutique's brief asks for warm, conversational copy with light humor, and the Jun 2 Instagram caption opens, "Finally, a dress you can wear to the farmer's market *and* to dinner." The owner then approves the captions or requests edits. In the example she asks, "Jun 4 caption — add the price at the end. 'USD 88, link below.'" The caption is updated, and staging in HubSpot follows.